# Worked example: October cost for each child organization

A company has a parent organization with several child organizations linked under it, and finance wants October 2026 spend for each one. The cost endpoint of the Usage and Cost Analytics API (beta) answers this when it's called with a `read:analytics` key created at the parent organization level.

Without further parameters, the rows would add all children together. Grouping by `organization_id` separates them. In the Python SDK:

```python
import anthropic

client = anthropic.Anthropic()

rows = client.beta.organization.analytics.cost.list(
    starting_at="2026-10-01T00:00:00Z",
    ending_at="2026-11-01T00:00:00Z",
    group_by=["organization_id"],
    limit=100,
)

for row in rows:
    print(f"{row.group.organization_id}: {row.cost.amount} cents")
```

Each printed amount is in cents, so `"41280.000000"` would mean $412.80. To narrow the report to certain children, list them in `organization_ids[]`; an ID from outside the parent's children contributes no match. Like the grouping, that filter is reserved for a parent organization's key.

Three membership rules determine what the output contains:

1. The set of children is the set linked when the request is made. A child that joined on October 20 brings its earlier October usage along.
2. An organization that has left is dropped completely, including usage from when it was still linked.
3. Children with HIPAA readiness enabled are excluded, and the response carries no notice of it.

Timing matters too. Every response has a `data_refreshed_at` timestamp, and usage later than it is missing or partial; earlier usage might also be incomplete. Refreshes typically land within 4 hours but can take up to 24, so a run early on November 1 may undercount October 31. A later run can still return different values, because no fixed date makes a month final.